To specify audio and video settings when joining a Zoom Video SDK session from Flutter, the Zoom plugin's Session Join Pattern example (in anthropics/knowledge-work-plugins) writes them as Dart maps of string keys and boolean values. One map is `{'connect': true, 'mute': true}` and the other is `{'localVideoOn': true}`. The first goes to the `audioOptions` field of `JoinSessionConfig`, the join configuration object, and the second to its `videoOptions` field.

```dart
final joinConfig = JoinSessionConfig(
  sessionName: 'my-session',
  token: '<VIDEO_SDK_JWT>',
  userName: 'Mobile User',
  audioOptions: {'connect': true, 'mute': true},
  videoOptions: {'localVideoOn': true},
);
```